`assignPhoneNumber` is the Zoom Phone API operation that assigns a phone number to a user, and `UnassignPhoneNumber` is the operation that unassigns one. Assignment is a POST request on a path containing the `userId`. Unassignment is a DELETE request whose path also includes the `phoneNumberId`. The Zoom plugin in Anthropic's knowledge-work-plugins repository lists the pair under the Phone Numbers tag of its Phone reference.

```
POST   /phone/users/{userId}/phone_numbers
DELETE /phone/users/{userId}/phone_numbers/{phoneNumberId}
```